The GitHub integration at **Organization settings > Connectors** can be turned back on after the unified HIPAA configuration switches it off in a Claude Enterprise organization. Doing so means accepting a notice, and it lets developers connect a github.com account again. The step is optional and only needed if developers must make such a connection. GitHub can open an outbound path from Claude Code cloud sessions, and the organization's Business Associate Agreement (BAA) doesn't cover data that leaves through it.